Beta headers on Claude Platform give access to experimental features and new model capabilities before those become part of the standard API. Claude Managed Agents is one feature reached this way. It runs agents in sessions, each with its own isolated sandbox, and it is enabled with the header value `managed-agents-2026-04-01`. Its cloud sandboxes are in beta on every model.